Tasks were placed in the data layer of the Model Context Protocol (MCP) by SEP-1686, created 2025-10-20, because data-layer operations give consistent semantics across all transports. The sHTTP proposals it reviewed adjust stream management and retry semantics, but stdio has no equivalent extension points, so implementers would have to solve the same problems differently for each transport. The proposal also held that retrieving a result multiple times, specifying a retention duration and handling cleanup are orthogonal to how messages are delivered.